`settingSources: []` in TypeScript, or `setting_sources=[]` in Python, tells the Claude Agent SDK to skip all three settings sources: user, project and local.

```python
options = ClaudeAgentOptions(
    setting_sources=[],
)
```

The empty list does not turn off every input. Some inputs, such as managed policy, load independently of the list, so they still reach the session when the list is empty.